Picking a hosting option for a Claude deployment on Microsoft Foundry also decides which features the deployment accepts. One hosted on Azure deliberately answers `400 Bad Request` when a request relies on programmatic tool calling, Agent Skills, the Files API or code execution. An application that depends on those features needs the Hosted on Anthropic option, where they are available. Users of Claude Code get an automatic adjustment, as it recognizes an Azure-hosted deployment and changes its feature set to match.